The `--max-idle` timer of the `ant` CLI worker measures how long a self-hosted Claude Managed Agents (beta) session has been idle, with one exclusion: idle time under a `requires_action` stop reason is not counted. What happens at expiry depends on the command. `ant beta:worker run` exits. `ant beta:worker poll` continues with the next work item. The default is `60s`, and a poller with an `--on-work` script ignores the flag.